**Q: Should I fetch an Entra token string and hand it to `api_key` on the Python Foundry client?**

The Python `AnthropicFoundry` client has a dedicated argument for Microsoft Entra ID, `azure_ad_token_provider`, which you use in place of an API key. Build the provider with `azure.identity`, giving it `DefaultAzureCredential()` and `"https://ai.azure.com/.default"`:

```python
from anthropic import AnthropicFoundry
from azure.identity import DefaultAzureCredential, get_bearer_token_provider

client = AnthropicFoundry(
    resource="example-resource",
    azure_ad_token_provider=get_bearer_token_provider(
        DefaultAzureCredential(), "https://ai.azure.com/.default"
    ),
)

message = client.messages.create(
    model="claude-opus-5-6",
    max_tokens=1024,
    messages=[{"role": "user", "content": "Hello!"}],
)
```

Entra ID authentication must already be enabled on the Foundry resource. Swap `example-resource` for your resource name, and use your deployment's name in `model` if you customized it.